`start` is a skill in the Zoom plugin, a partner-built Claude plugin kept under `partner-built/zoom-plugin` in the GitHub repository anthropics/knowledge-work-plugins. Users invoke it as the slash workflow `/start`, and its definition lives at `skills/start/SKILL.md`. The skill serves as the plugin's default entry point, and its description opens with "Start here for any Zoom integration or app idea." The plugin as a whole supports planning, building and debugging Zoom integrations.